**Is there a Code with Claude session on how to split an agent's logic up? I never know whether something should be a tool call, a skill, or its own agent.**

Yes. The Code with Claude session on composing multi-agent systems with skills and MCP is built around that question. Its description opens by asking, "When does logic belong in a tool, a skill, or a subagent?" The session teaches a decision framework for choosing among those three places when you have a piece of agent logic to put somewhere. You pick the framework up through hands-on work on an inherited 402-line inventory agent, which you break apart on Claude Managed Agents while running evals along the way.